# Questions and answers: streamed tool input on the Claude API

When a streamed Claude Messages API response calls a tool, it contains a `tool_use` content block whose `input` field holds the arguments.

**Why does `json.loads` fail on a single tool delta?**

Each delta is only a fragment. Updates to `input` travel as `input_json_delta` deltas, and their `partial_json` field is a partial JSON string, which allows the finest granularity:

```sse
event: content_block_delta
data: {"type": "content_block_delta","index": 1,"delta": {"type": "input_json_delta","partial_json": "{\"location\": \"San Fra"}}
```

The finished `tool_use.input` is always an object, even though it streams as strings.

**When should the fragments be parsed?**

Concatenate them and parse once the block's `content_block_stop` event arrives. A library such as Pydantic offers partial JSON parsing, and the Anthropic SDKs provide streaming helpers. In Python and TypeScript, those helpers additionally expose the parsed `input` incrementally during the stream.

**Why do tool deltas come in bursts?**

The API's default is to hold each key and value of `input` until it is complete. It then releases that pair as several `content_block_delta` events of chunked partial JSON. While a value is still being generated, there can be a gap between events.

**Do strict tool calls follow the same rhythm?**

Not necessarily. The input of a strict tool call might show up all at once when the call ends. Its `tool_use` block can also remain open, meaning no `content_block_stop` is ever sent for it. An open block is the last block: nothing follows it.

**What tells the application to execute the tool?**

The stop reason does. Run tool calls only when it equals `tool_use`.